`subscription_cancellation_scheduled` and `subscription_resumed` are a pair of activity types in the Claude Compliance API feed at `GET /v1/compliance/activities`. The first, `subscription_cancellation_scheduled`, records that a subscription cancellation was scheduled at the end of the billing period. The second, `subscription_resumed`, records that a scheduled subscription cancellation was reversed. Their response objects are `SubscriptionCancellationScheduled` and `SubscriptionResumed`.